**The speaker button and `$.audio.play`**

`$.audio.play` is the call a Claude Code mod (a plugin that extends Claude Code through hooks) uses to play an audio clip. In a cloud session in the Desktop app's Code tab, the call can be silent simply because sound is off. After the app receives a clip, a speaker button appears in the session's title bar. A crossed-out button means sound is off. Select it to turn sound on, then trigger the clip again to hear it.